Beyond its six required fields, a manifest for an MCPB bundle (a packaged local MCP server) can say more about the package under schema v0.4. A friendlier name goes in `display_name`, without which `name` is used. Markdown for the detail page goes in `long_description`. Images use `icon`/`icons` and `screenshots`, and search terms use the string array `keywords`. Links use `homepage`, `repository`, `documentation`, `support` and `privacy_policies`. The SPDX identifier belongs in `license` and i18n bundles in `localization`. Install-time fields are declared in `user_config`, and host, platform and runtime requirements in `compatibility`. None of these is required.